### Can one environment variable hold the key for both Claude calls and compliance calls?

*My service already loads a Claude API key to talk to the models. I'd like to reuse it for a nightly job against Anthropic's Compliance API and avoid managing a second secret.*

You'll need a second credential. An ordinary Claude API key, recognizable by the prefix `sk-ant-api03-...`, authenticates calls to Claude models on the Claude API and nothing under `/v1/compliance/*`. Give the nightly job its own secret: either a Compliance Access Key (`sk-ant-api01-...`) or an Admin API key (`sk-ant-admin01-...`). If the service runs on Claude Platform on AWS or on Claude Models on Google Cloud (Anthropic managed), the job uses that platform's credentials in place of a key.